**"Another organization has used this bucket"**

**Test setup** in the Claude Console, or the Admin API activate request, can report that another organization has used your Google Cloud bucket. Delete the storage destination, which is Anthropic's record of the bucket, then redo the bucket setup under a new bucket name in a new empty folder. The bucket, key, and roles from your first Terraform apply remain in place. A bucket name that is already taken gets the same treatment, and there the first apply's key and roles stay in your project. This applies to customer-owned storage in Enterprise Frontier Safeguards (beta).